**Comparing Three Tool Families in the Files.com MCP Connector**

The Files.com MCP connector brings a Files.com site into Claude and supplies named tools. Each tool name pairs an action with an object, so the tools can be compared by the object that they act on. Three families are compared here: files and folders, bundles, and the administrative set of users, groups and permissions. Bundle is the object name that appears in tools such as `Create_Bundle`.

| Object | Create | Find | Delete | Other |
|---|---|---|---|---|
| File | | `Find_File` | `Delete_File` | `Copy_File` |
| Folder | `Create_Folder` | | | |
| Bundle | `Create_Bundle` | `Find_Bundle` | `Delete_Bundle` | |
| Bundle recipient | `Create_Bundle_Recipient` | | | |
| Bundle notification | `Create_Bundle_Notification` | `Find_Bundle_Notification` | `Delete_Bundle_Notification` | |
| User | `Create_User` | `Find_User` | `Delete_User` | |
| Group | `Create_Group` | `Find_Group` | `Delete_Group` | |
| Permission | `Create_Permission` | | `Delete_Permission` | |

Four objects have a Create, a Find and a Delete tool in this comparison: bundles, bundle notifications, users and groups. Permissions appear with a Create tool and a Delete tool. Folders and bundle recipients each appear once, with a Create tool. Files are the one object here that has a Copy action, which sits beside Find and Delete.

By count, the file and folder family has four of these tools, the bundle family has seven, and the family for users, groups and permissions has eight.